When a merge queue misbehaves, one question is whether something shifted around the time the trouble began. Candidates include a merge to a pipeline definition, a deploy of CI infrastructure, a flag being ramped, or an event affecting runner capacity. Gathering these from the `{{deploys}}`, `{{flags}}` and `{{code}}` placeholders, which stand for whichever tools a team has connected, is the "Timeline" step of `skills/triage/references/merge-queue.md`, the fictional worked example in Anthropic's On-Call Kit.